The night before the Code with Claude conference, a consultant named Dev is preparing his laptop for the "Picking the Right Model" workshop. He hasn't decided whether to bring a client-style test suite of his own or use the fallback benchmark, and he wants to know what to install.

Either way, the workshop requires two things: Claude Code and an `ANTHROPIC_API_KEY`. For Option A, in which attendees bring their own eval, the workshop README lists nothing further. Option B, which uses Sierra's tau2-bench airline domain as a stand-in eval, adds two requirements: Python 3.12 or 3.13, and `git`. To keep both options open, Dev should set up Claude Code, have his API key ready, confirm that his Python version is 3.12 or 3.13, and check that `git` is installed.